**`old_str` should match one location**

`old_str` is the parameter of the Claude API text editor tool's `str_replace` command that holds the text to replace. An implementation should make sure that this text matches exactly one location in the file, which avoids unintended edits. If several places match, the application returns an error in the `tool_result`, flagged with `is_error`:

```json
{
  "type": "tool_result",
  "tool_use_id": "toolu_01A09q90qw90lq917835lq9",
  "content": "Error: Found 3 matches for replacement text. Please provide more context to make a unique match.",
  "is_error": true
}
```